A platform that calls Claude on Amazon Bedrock or Claude Models on Google Cloud (Google managed) should keep its own usage apart from the traffic it sends for end customers. The AWS account or Google Cloud project holding its own usage can stay unlinked. Every account or project whose requests carry user profile IDs, which attribute traffic to end customers, should be linked through Anthropic's Verification Portal. The sole correct target for those links is the organization where the user profiles are created.